**Troubleshooting: `404` when creating a ZDR enrollment link**

*Applies to:* Claude Platform vendors whose customers (end customers) apply to Anthropic for zero data retention (ZDR) from an enrollment link created for their user profile.

*Symptom:* The call that creates the enrollment link returns a `404`.

*Check 1: the user profile ID.* Confirm that the ID is right. The remaining checks apply once it is.

*Check 2: the terms.* An admin must have accepted the **Platform Zero Data Retention terms** in the Verification Portal. Accepting the Enterprise Frontier Safeguards terms doesn't count, because they don't replace the ZDR terms. If the ZDR terms don't appear, ask your account team. A pending approval of your own company for Enterprise Frontier Safeguards doesn't block acceptance: that approval is required for this path, but the terms can be accepted before it comes, and you never have to set the program up. Unless you use only a model that has a later date from Anthropic, finish separating traffic before you accept. Afterward, verify that access is on, and hold off on moving any end customer's traffic until that customer is approved.

*Check 3: the organization setting.* The organization that creates user profiles and links must be set to **Customer use** in the portal. It also has to be on the Claude API and without HIPAA readiness, and it is usually the one that serves end customers.

*Check 4: timing.* Access can take a few minutes, so wait and retry.

*Escalation:* If the error continues, contact your account team.